In a text-adventure game on Claude Sonnet 5.5, some stories run for weeks. The server sends each saved story back in full, including the model's reasoning. The developer wants to deploy a revised system prompt and a renamed "roll dice" tool to all of them during the move to Claude Sonnet 5.6.

That rollout conflicts with a rule for Messages API code on Claude Sonnet 5.6. Code that sends thinking blocks (the reasoning parts of earlier responses) back to the model must keep earlier turns, the system prompt and the tools unchanged. Edits to earlier turns return errors by default, which is one of the biggest changes from Claude Sonnet 5.5.

For code coming from Claude Sonnet 5.5 or Claude Haiku 5.5, any migration step that alters the system prompt or tools belongs in new conversations. New stories get the revised prompt and tool, and ongoing stories keep their originals.